**Reading the Claude Console labels during Enterprise Frontier Safeguards setup**

Setting up Enterprise Frontier Safeguards (EFS, in beta) on Claude Platform on AWS happens mostly on the Data retention page, `platform.claude.com/data-controls/retention`. The table explains the labels you meet there.

| Label | What it means |
| --- | --- |
| **Organization** | The selection at the top of the page under which you add buckets and keys. |
| **Encryption keys** | The place to register a customer-managed key with Anthropic. |
| **Connect storage** | The dialog for adding a bucket. |
| **AWS account ID** | A prefilled field in that dialog, holding the AWS account you signed up with. |
| **Test setup** | The check a bucket must pass before workspaces can use it. |
| **Ineligible** | A badge on the **Enterprise Frontier Safeguards** card, with a tooltip giving the reason and the action to take. |

Two of the values on screen deserve a second look.

The prefilled **AWS account ID** is only a default. If you intend to create the bucket in some other AWS account, overwrite the field with that account's ID.

The word "optional" may appear beside a workspace's **Safety Case and Transcript storage** setting, which determines where Anthropic sends the Transcripts and Safety Cases that your team reads. Disregard it, because EFS needs a bucket in that setting. Left empty, it can make the save fail or leave Anthropic Human Review switched on.

An absent control means something different from a flagged one. The **Ineligible** badge, which appears for example on an existing workspace on **Legacy ZDR** (Zero Data Retention), carries its own instructions. A card that the Console hides altogether is a matter for your Anthropic account team. The same goes for a missing **Safety Case and Transcript storage** setting, and in that case you contact the team before saving.